# Troubleshooting: 400 and 404 from `organization_id` on Get Plugin Version

The Claude API endpoint `GET /v1/organizations/plugins/{plugin_id}/versions/{version}` takes an optional query parameter, `organization_id`, that names the organization to read. The entries below cover the errors that this parameter can produce.

**The response is a 400.** Check the format of the value. The parameter accepts the organization's UUID or its ID prefixed with `org_`. A value in neither form returns a 400.

**The response is a 404 and the key spans a parent's linked organizations.** Keys with the `read:org_audit` or `read:compliance_org_data` scope that were created for all of a parent organization's linked organizations can target children of that parent. A 404 results when the named organization is not a child of the key's parent.

**The response is a 404 although the organization is a child.** The same status comes back when the Plugins API is not available in the named organization. The Plugins API serves Claude Enterprise organizations only, and it excludes Claude Platform (Claude Console) organizations and organizations with HIPAA readiness enabled.

**The response is a 404 with any other kind of key.** Such a key may pass only the ID of its own organization. Naming a different organization returns a 404.

**The request left the parameter out.** Omitting it is not an option for a key that has no organization of its own. That key must pass `organization_id` on every call.